OpenTelemetry API tracing, the Claude Platform feature that sends spans to an OTLP endpoint you configure, has a HIPAA status of "Not eligible". That status doesn't shut HIPAA organizations out of the feature entirely, because they can export metadata. HIPAA eligibility is separate from zero data retention, for which API tracing is eligible, with restrictions for Covered Models.